Tomás maintains an MCP server whose search tool takes a place name that is sometimes plain English and sometimes Japanese. He considers adding a note to the tool definition saying that this parameter's header is always encoded.

SEP-2243 (an MCP proposal for the Streamable HTTP transport, created 2026-02-04, now Final) considered that idea as implicit encoding, with an annotation such as `"x-mcp-header-encoding": "base64"`, and rejected it. Intermediaries such as proxies would need the tool schema to tell encoded values from literal ones, which defeats the purpose of exposing values in headers. A static per-parameter decision also handles mixed values like his poorly.

Tomás leaves the annotation out. In the accepted design the value signals its own encoding: an unsafe value in the `Mcp-Param-{Name}` header is wrapped as `=?base64?{value}?=`, and plain ASCII is sent as is. The current MCP specification is authoritative for later changes.